Any question about a user's own paid ads or ad accounts has a designated place to begin in the PaidSync plugin for Claude. The account might be on Snapchat, Reddit, Pinterest or X, or on Google Ads, LinkedIn, TikTok, Microsoft Advertising or Meta, meaning Facebook and Instagram, among other platforms. The skill to start from shares the plugin's name and is written `paidsync`.